In Claude Code's `/config`, the entry **Switch models when a message is flagged** has two options: **Switch automatically** and **Ask each time**. The settings key behind it is `switchModelsOnFlag`, which User, Project, Local, and Managed settings files all accept. If you have never set it, a request flagged by a safety classifier leads Claude Code to change to the fallback model on its own, with the exception that an interactive session may ask you before switching.